# Choosing an auth type for a Claude Tag Bundle credential

A Bundle credential is a secret that Claude Tag adds to a session's requests to an outside service. The beta Create Bundle Credential endpoint of the Claude API accepts four values for `auth.type`. Pick the one that matches how the service authenticates.

| The service expects | `auth.type` | Required fields |
|---|---|---|
| Fixed headers | `bearer` | `headers` |
| HTTP Basic authentication | `basic` | `username`, `password` |
| A token from a Google Cloud service-account key | `gcp_service_account_key` | `key`, `scope` |
| A token obtained with a signed JWT (RFC 7523) | `oauth2_jwt_bearer` | `audience`, `issuer`, `private_key`, `token_endpoint` |

**Fixed headers.** `bearer` carries between 1 and 16 name and value pairs, each overriding a same-named header from the session.

**Username and password.** `basic` takes a username of 1 to 512 bytes and a password of up to 8,192 bytes. An empty password is valid.

**Google Cloud.** `key` is the service account's JSON key file, and `scope` is one or more OAuth scopes separated by spaces. Claude Tag uses them to get the access token that it sends. The optional `subject` names a Google Workspace user to act as.

**Signed JWT.** `private_key` must be an unencrypted RSA key in PEM format, and `token_endpoint` is the HTTPS URL where the JWT is exchanged for an access token. `audience` and `issuer` become the `aud` and `iss` claims.

Seven other types are managed in claude.ai and are not among those this endpoint accepts: `anthropic_oidc`, `aws_sigv4`, `body_param`, `mcp_oauth`, `oauth2_authorization_code`, `oauth2_client_credentials` and `gcp_iap`.